**Key names for the computer toolset's `key` action (Claude Messages API)**

The `key` action of the Claude Messages API computer toolset takes key names that are case-insensitive. A "+" combines modifiers with a key, as in "ctrl+s", "alt+Tab" or "ctrl+shift+Escape". Common names that are supported include "Return", "Tab", "Escape", "Up", "Down", "Left", "Right", "Home", "End", "Page_Up", "Page_Down", "Delete" and "BackSpace". The name or combination goes in the `text` field of the action's input.

```json
{"text": "alt+Tab"}
```